`"downloadable": true` appears in the metadata of a Claude Files API file when that file can be fetched back from Anthropic's storage. Files that skills or the code execution tool created carry this value. A document or image that your application uploaded does not, and a download request for it returns a 400 error. With the Anthropic Python SDK, you can inspect the metadata before attempting a download:

```python
file = client.files.retrieve_metadata(file_id)
print(file)
```